**Telling cache writes from cache hits in a Claude API response**

After enabling prompt caching, a developer needs evidence that later requests reuse the stored prefix. The first Claude Messages API request normally shows tokens being written and zero tokens read. Follow-up requests with the same prefix should show those previously cached tokens being read. Both counts are in the response's usage data: writes appear under `cache_creation_input_tokens` and hits under `cache_read_input_tokens`, the two fields used to monitor cache performance.